**`report.html`: full viewer and lite report**

`report.html` is the results page produced in the `/claude-api build-eval` workflow for evaluating a Claude-powered app, and it comes in two forms. The full viewer has a Transcripts tab where clicking into a case shows the whole exchange (system prompt, every tool call and result, the model's response) alongside the grade and the judge's reasoning. The lite report instead links each per-case row to that case's trace file.